Tired of permission errors, a graduate student on a shared lab machine considers letting her sandboxed scripts write anywhere in her home folder. Anthropic Sandbox Runtime (srt) would accept a wide `allowWrite` list, but overly broad write permissions can enable privilege escalation attacks. Three kinds of location are risky: directories containing executables in `$PATH`, system configuration directories, and user shell configuration files such as `.bashrc` and `.zshrc`. The danger comes later, when other users or system processes access those files, because that can lead to code execution in a different security context. She keeps writes to the current directory in `~/.srt-settings.json` and leaves those locations out.

```json
{
  "filesystem": {
    "denyRead": [],
    "allowWrite": ["."],
    "denyWrite": ["~/sensitive-folder"]
  }
}
```